The `submit-solution` skill in anthropics/cwc-workshops lists four possible answers to its question about which subagent approach an attendee used in cycle 3 of the StockPilot workshop: `callable_agents`, `spawn_subagent`, `inline`, or something else. The chosen approach is recorded in the pull request body, where the skill's template shows the same choices with the last one written as `other`.

```markdown
- Subagent approach: <callable_agents | spawn_subagent | inline | other>
```